**Which companies show up as case studies in Anthropic's finance deployment guide?**

Four organizations are named. Anthropic's deployment guide for financial services includes customer stories from AIG, Commonwealth Bank of Australia, IG Group, and Moody's. Anthropic listed them in "Deploying Claude across financial services," the May 5, 2026 article that introduced the guide. In the guide, these customer stories appear alongside a product matrix for Claude's products, 10 pre-built finance agent templates, a three-phase adoption playbook, and use cases sorted by financial sector.